**Our audit key spans all linked orgs. Will it list plugins in each one?**

*It holds `read:org_audit`. I'm planning a plugin inventory across the whole company.*

It will where the organization has access to the Plugins API. A Claude Enterprise Admin API key that holds `read:org_audit` and reaches all linked organizations (the organizations under one parent organization) can read two things across them:

- The Compliance API of every linked organization
- The Plugins API of any linked organization that has access to it

Your inventory therefore covers only the linked organizations with Plugins API access, and the scope allows only `GET` calls there. Don't expect the same reach from a replacement key: a new key with `read:org_audit` reaches only the organization it is created in.